Message threads (beta) in the Anthropic Python SDK, created with `client.beta.messages.thread(...)`, do not copy the objects you pass to them. An edit made to such an object afterwards can reach later requests, and that includes automatic resumes of a turn. For this reason, every user should have a thread of their own and objects of their own.

```python
def new_thread():  # call once per user
    return client.beta.messages.thread(
        model="claude-sonnet-5-6",
        max_tokens=1024,
        system="You are a support agent for Acme.",
    )
```